Two workspaces now sit side by side in the Claude organization of a genealogy report writer, and the developer wants to tidy away the old one before pointing customer traffic at the new one. That order is backwards.

The product uses Linked billing, a beta Claude API feature through which customers pay for the product's Claude usage from their own Claude organization. Any request sent with a customer's own access token runs in the OAuth app's default workspace. Archiving a workspace revokes the OAuth tokens of its customers and can't be undone.

For that reason, archiving is the sixth and last step of a workspace move. It comes after adding the operator service account to the new workspace, saving the change, waiting a few minutes, refreshing tokens, and having customers without refresh tokens approve again. Even then, the developer archives the earlier workspace only if it's no longer needed.